`http://localhost` is the loopback redirect URI that the Claude for Government Microsoft 365 connector uses for browser sign-in: Microsoft Entra replies to a temporary listener on the member's machine, so the response stays on the device. The `ms-appx-web://Microsoft.AAD.BrokerPlugin/APPLICATION_CLIENT_ID` and `msauth.com.anthropic.claudefordesktop://auth` URIs let Claude Desktop sign in through the operating system's account broker on Windows and macOS devices that meet the brokered sign-in requirements. That brokered route carries the device-identity claim checked by Conditional Access policies like **Require compliant device**. Register all three, even when unsure they are needed.